With programmatic tool calling, a Claude API feature, Claude writes a script that invokes the developer's tools from inside a code execution container. The tools no longer need a separate round trip through the model for every call. Multi-tool workflows see lower latency as a result. Token use also falls, since the script can filter or process the returned data before any of it enters Claude's context window. The feature needs the code execution tool at version `code_execution_20260120` or later.